Imported from `@anthropic-ai/sdk/helpers/beta/json-schema`, `betaTool` defines a tool for the Anthropic TypeScript SDK's beta tool runner. It accepts `name`, `description`, a JSON Schema `inputSchema`, and a `run` function. The input that Claude generates is not validated at runtime, so checks that the tool needs go inside `run`.

```typescript
import { betaTool } from "@anthropic-ai/sdk/helpers/beta/json-schema";

const calculateSumTool = betaTool({
  name: "calculate_sum",
  description: "Add two numbers together",
  inputSchema: {
    type: "object",
    properties: {
      a: { type: "number", description: "First number" },
      b: { type: "number", description: "Second number" }
    },
    required: ["a", "b"]
  },
  run: async (input) => {
    return String(input.a + input.b);
  }
});
```